# Annotated listing: a streaming tool runner in Go, in three parts

This listing uses the tool runner in the Claude Go SDK, a beta feature that runs your tools and manages the conversation loop. `client` comes from `anthropic.NewClient()`, `ctx` from `context.Background()`, and `calculateSum` is a tool you have already defined.

**Part 1: construction.**

```go
runner := client.Beta.Messages.NewToolRunnerStreaming(
	[]anthropic.BetaTool{calculateSum},
	anthropic.BetaToolRunnerParams{
		BetaMessageNewParams: anthropic.BetaMessageNewParams{
			Model:     anthropic.ModelClaudeOpus5_6,
			MaxTokens: 1024,
			Messages: []anthropic.BetaMessageParam{
				anthropic.NewBetaUserMessage(anthropic.NewBetaTextBlock("What is 15 + 27?")),
			},
		},
	},
)
```

Two arguments go in. The first is a `[]anthropic.BetaTool` slice. The second is an `anthropic.BetaToolRunnerParams`, which wraps `BetaMessageNewParams` holding `Model`, `MaxTokens` and `Messages`. The non-streaming constructor, `NewToolRunner`, accepts arguments of the same shape.

**Part 2: iteration.**

```go
for events, err := range runner.AllStreaming(ctx) {
	if err != nil {
		log.Fatal(err)
	}
	for event, err := range events {
		if err != nil {
			log.Fatal(err)
		}
		// Part 3 goes here
	}
}
```

Each value of `events` is the stream for one API call, and each value of `event` is one item in that stream. Both `range` clauses produce an `err`, so both loop bodies start by testing it.

**Part 3: dispatch.**

```go
switch eventVariant := event.AsAny().(type) {
case anthropic.BetaRawContentBlockDeltaEvent:
	switch deltaVariant := eventVariant.Delta.AsAny().(type) {
	case anthropic.BetaTextDelta:
		fmt.Print(deltaVariant.Text)
	case anthropic.BetaInputJSONDelta:
		fmt.Print(deltaVariant.PartialJSON)
	}
case anthropic.BetaRawMessageStopEvent:
	fmt.Println()
}
```

The first type switch, on `event.AsAny()`, separates content block deltas (small increments of content) from the message stop event. A delta needs a second switch, on `Delta.AsAny()`, because it may carry text in `Text` or partial JSON in `PartialJSON`. The stop event prints a newline, which ends that message's output.